**Moving from Claude Haiku 4.5 to Claude Opus 5.6: redo the page-image budget?**

*I figured a bigger model would look at PDF pages in finer detail and charge more visual tokens for each.*

Keep the budget you have. On every Claude model, including `claude-haiku-4-5-20251001` and `claude-opus-5-6`, the image of a PDF page uses at most 1,568 visual tokens (the tokens consumed by image input). The reason is that the API fits PDF page images within the limits of the Standard resolution tier, whichever model receives the request. The cap covers the image portion only. Each page's extracted text is counted in addition, typically 1,500–3,000 tokens depending on content density.